**A deploy request while the tests are unfinished**

Tests are still executing, yet Claude asks to deploy. That can happen with async tools on the Claude API, and your application's code is responsible for blocking a deploy, a payment or any similarly risky action until its check or approval has passed. The situation arises because the test tool, a custom tool, got this as its first answer:

```json
{ "type": "tool_result", "tool_use_id": "toolu_01", "content": "Started job 12. The tests are still running.", "status": "running" }
```

The field that made the call async is `"status": "running"`.